**Q: Our company uses Workday and someone mentioned a Claude plugin for it. I'm not in HR or IT, just a regular employee, so what would I actually be able to do with it day to day?**

That plugin is Sana from Workday, a connector between Claude and Workday's Sana. According to its Claude marketplace listing, employees can check their pay or time off, find policy answers, submit expenses and manage supported approvals, all without leaving Claude. The listing attaches a condition: the available capabilities depend on your organization's entitlements and configuration. Your company's setup therefore decides which of these tasks you can actually do through the connector, and for approvals the listing promises only the supported ones.